An unattended session that ends its turn is never woken again, so in the Claude Security plugin's GitHub Action job Claude is instructed to keep its turn until every dispatched agent is done. Those agents, the patch-generators and patch-verifiers, are told their limits: one attempt at the project's documented test command, no second attempt at a refused command through a different spelling or tool, and no ad-hoc probes (`python3 -c`, `pip`, a hand-written harness). Whatever could not run is reported, and they judge by reading. The instructions come from the plugin's ci-review skill for Claude Code.